**Observing refusal fallback in PHP and TypeScript Claude apps**

A PHP developer who wants to see each retry just before the beta refusal fallback middleware sends it can get the refused message, the fallback entry about to be used, and its index. The option for that is `onFallback`, which is unset unless you provide it. A TypeScript developer may instead want to react when a streamed refusal gets through to application code. The reason appears in `kind` as `request_failed`, `chain_exhausted`, or `no_credit_token`, and the option is `onError`, whose default behavior is logging.